Extended thinking, Claude's feature for reasoning before it answers, changes the structure of the assistant message. With the feature off, a user message containing a text block gets back an assistant message containing a text block. With it on, the assistant message holds two distinct blocks: first a thinking block with Claude's reasoning process, then a text block with the final response. The Claude Academy course "Claude with Google Cloud's Vertex AI" describes both shapes.